An automotive supplier's integration team has an export script that reads Claude chats and files, and nobody wants its first run to hit colleagues' real data. They need a separate environment where every Compliance API endpoint, for activity records and for content, can be tried.

A full sandbox pairs two organizations under one parent and takes three steps:

1. Ask your Anthropic representative to set up a Claude Enterprise sandbox organization.
2. Create a Claude Console organization yourself at `platform.claude.com`, using the same email address.
3. Sign in to claude.ai as the primary owner of the Claude Enterprise organization, open the Organization and access page under **Organization settings**, and link the two with **Merge organizations**.

That section appears only with a parent organization and a verified domain, and it is hidden for hybrid deployments or parents enrolled in Centralized Management. After linking, the team creates keys and starts querying.